**Q: Our shared request builder attaches `temperature` and `top_p` to every Claude call. What values should I pick for Claude Haiku 5.5?**

Don't pick any. Requests to Claude Haiku 5.5 should omit `temperature`, `top_p`, and `top_k`, so the right change is to leave those fields out instead of tuning them.

In your case, update the request builder so that it drops `temperature` and `top_p` whenever the model is `claude-haiku-5-5`. Check for `top_k` while you're there, because it's on the same list. If you're moving existing code over to this model, the Claude Haiku 5.5 migration guide covers the code changes.